An automation engineer runs Claude Code unattended in a pipeline. For certain steps he wants neither a yes nor a no right away. He would like the run to stop, wait until a colleague has looked, and be checked again later.

Claude Code 2.1.89 added a permission decision that fits: `"defer"`, for `PreToolUse` hooks, which run before a tool call. With it, a headless session (one run non-interactively) can pause at a tool call. Resuming with `-p --resume` has the hook re-evaluate the call:

```bash
claude -p --resume
```

He writes his `PreToolUse` hook to give the `"defer"` decision while the colleague's review is pending. Once the review is finished, he resumes the session, and the hook is asked to decide on that tool call again.